**`action` in an MCP `ElicitResult`**

`action` records what the user did in response to an `elicitation/create` request in the Model Context Protocol (MCP), schema version 2026-07-28. It is a required field of `ElicitResult`, the client's result, and takes one of three values. `"accept"` means the user submitted the form or confirmed the action. `"decline"` means the user explicitly declined. `"cancel"` means the user dismissed the request without making an explicit choice.

```ts
action: "accept" | "decline" | "cancel";
```